**Q: Do the built-in Claude roles on Google Cloud overlap, or does each cover its own separate area? I'm drawing up an access matrix.**

They nest, so your matrix has three cumulative tiers. For Claude Models on Google Cloud (Anthropic managed), the predefined IAM roles build on each other:

- `roles/claude.viewer` (Claude Viewer) holds every `get` and `list` permission on workspace resources.
- `roles/claude.user` (Claude User) holds all of Viewer's permissions and every other permission on workspace resources, such as `messages.create`.
- `roles/claude.admin` (Claude Admin) holds all of User's permissions and adds the ones checked on your Anthropic organization, such as `externalKeys.*`.

Nothing in a lower tier is missing from a higher one. Whichever role you choose, you grant it on the Google Cloud project.